When an agent in a Claude Managed Agents session (beta) saves its work under `/mnt/session/outputs/`, a C# application can enumerate those files by session. The request names the session and adds an explicit beta value, `managed-agents-2026-04-01`, which the session filter requires. The filter is `ScopeID`, the value goes in `Betas`, and the method is `client.Beta.Files.List`:

```csharp
var files = await client.Beta.Files.List(new()
{
    ScopeID = session.ID,
    Betas = ["managed-agents-2026-04-01"],
});
```

To walk through the entries, use `await foreach (var file in files.Paginate())`.